**Q: I saw something called "smart reports" mentioned for Claude. What is it, and is it actually out yet?**

Yes, it's out. Anthropic's Claude changelog announced that smart reports are now generally available for Claude Enterprise. A smart report shows what a team gets done with Claude and what that work costs. It does this by grouping the team's work into workstreams and presenting spend, deliverables, and points of friction. On the changelog, the feature is filed under the department "IT and admins" and the account type "Enterprise." Keep in mind that the reports are off by default, so general availability doesn't mean they are already switched on in your organization.